**Q: What does the cover slide example in ppt-template-creator look like, and what are the bracketed capitals?**

The SKILL.md template in ppt-template-creator, a skill in Anthropic's anthropics/financial-services repository that builds reusable skills from PowerPoint templates, includes a python-pptx cover slide example. It adds a slide to the presentation `prs` from the cover layout, then fills the title and subtitle placeholders by matching their `placeholder_format.idx` values:

```python
slide = prs.slides.add_slide(prs.slide_layouts[[COVER_IDX]])
for shape in slide.shapes:
    if hasattr(shape, 'placeholder_format'):
        idx = shape.placeholder_format.idx
        if idx == [TITLE_IDX]:
            shape.text = "Company Name"
        elif idx == [SUBTITLE_IDX]:
            shape.text = "Presentation Title | Date"
```

`[COVER_IDX]`, `[TITLE_IDX]` and `[SUBTITLE_IDX]` are blanks. They get replaced with the layout index and placeholder idx values found while analyzing the user's template.